The clinical-trial-protocol skill in Anthropic's anthropics/healthcare repository searches for similar trials through the ClinicalTrials.gov MCP Server, which it uses by way of two tools. `search_clinical_trials` filters trials and takes a `max_results` value that defaults to 25 and cannot exceed 100. `get_trial_details` takes an `nct_id` and returns eligibility, outcomes, design and contacts. The parameters are:

```
search_clinical_trials
  condition, intervention, sponsor, location,
  status ("recruiting"/"active"/"completed"/"all"),
  phase ("1"/"2"/"3"/"4"),
  max_results (default 25, max 100)

get_trial_details
  nct_id (e.g., "NCT04267848")
```